`awsAuthRefresh` is a Claude Code setting that runs your own command, such as `aws sso login`, to refresh the credentials in your `.aws` directory when the ones Claude Code has for Amazon Bedrock stop working. Claude Code first checks the current credentials against STS. Only when that check fails does it run the command, and afterward it reads the refreshed `.aws` directory.